**Q: WooCommerce Sales & CRO - Automations.app: does it promote anyone's product?**

It can. The Claude marketplace listing for this plugin, which audits a WooCommerce store URL for the points where shoppers drop off, carries a disclosure about Poptin. In the listing's words: "Results may recommend a free signup for Poptin’s own service or mention its paid plans." That covers two possibilities, a recommendation to sign up for Poptin's service for free and a mention of the plans Poptin charges for. The wording is "may", so the listing says either could appear in the plugin's results, without saying that every result will include them.